Looking up board games on publisher sites, a café's catalog assistant clicks the search box and then does nothing more. Its Python code grabs the first tool call in the response and ignores the rest.

With Claude's browser use tool (`browser_toolset_20260801`), one assistant turn from `claude-opus-5-6` can hold a single `tool_use` block or several. Several form a batch action, for example `left_click`, then `type`, then `key`. The executor, the code that drives the browser, should walk all of `response.content`:

```python
for block in response.content:
    if block.type != "tool_use" or block.toolset_name != "browser":
        continue
    # run this call to completion, then move to the next block
```

The calls run sequentially in the order they appear, never concurrently, because later ones usually depend on earlier ones. After a failure, the remaining calls aren't run, though each still receives an error result.